**Stop hook in Claude Code**

The Stop hook is a Claude Code event that fires when Claude finishes responding and would normally wait for the user's next input. A script attached to it can inspect what Claude produced and decide whether the task is truly complete. If work remains, the script can return JSON containing the following field, and Claude keeps working:

```json
"continue": true
```

This suits multi-step workflows. Typical uses are forcing Claude onward until every checklist item is done, verifying that tests pass, checking that generated code compiles before stopping, and triggering a summary at the end of a session.